To have the model provider check risky actions, Claude Desktop on third-party (3P) can send session details through the LLM gateway that you host. A boolean setting named **Server-side Auto mode checks** controls this, and its key is `inferenceGatewayAutoModeServerChecks`, introduced in version 4.16336.0. Administrators should not count on switching it off for Auto mode, because it is deprecated there, and turning it off will apply only to shell commands run outside Auto mode.